One application may want Claude to call its tools in parallel, while another may need that turned off. Both are possible on Claude Platform, since parallel tool calls can be enabled or disabled. An application that keeps them on also has formatting to get right, with message-history guidance and troubleshooting to draw on. The feature covering all of this is parallel tool use.